A product executive reviewing a possible acquisition wants to see quickly how the target's offerings would sit beside his own. A stock database blurb about the company doesn't help him.

For the Business & Product Overview of the Corp Dev (corporate development) tear sheet, the S&P Global plugin's tear-sheet skill, in Anthropic's financial-services repository, tells Claude not to paste the CIQ (Capital IQ) company summary. Claude rewrites it as one paragraph, not two, of 4-6 sentences covering:

- Core products or services and the problem they solve
- Technology or platform architecture, at a high level
- Key differentiators and competitive moat
- Customer segments: who buys and why
- Current strategic direction

The paragraph takes an acquirer's lens, because this audience evaluates acquisitions, not investments. The reader is thinking "How would this fit with what we already have?", so overlaps and complements should be easy to spot.